The team behind a call-center assistant already treats one workspace on Claude Platform on AWS as handling Zero Data Retention (ZDR) data, meaning data that must not persist server-side. Their current safeguard is a wiki note asking engineers not to upload transcripts or submit bulk jobs there.

AWS IAM can enforce that rule. Claude Platform on AWS maps every API route to an IAM action, so a Deny statement can switch off individual features for one workspace. The two actions to deny are `aws-external-anthropic:CreateBatchInference` (batch processing) and `aws-external-anthropic:CreateFile` (file upload), with the workspace ARN as the `Resource`.

This lockdown is useful for a workspace with ZDR data that must not persist server-side, and it leaves synchronous inference available, so the assistant still answers in real time. The Deny policy grants nothing itself and is attached alongside an Allow policy such as `AnthropicInferenceAccess`.